The Illinois plausibility-bands file in Anthropic's Claude for Law School Clinics plugin, `legal-clinic/references/plausibility-bands/IL.md`, is meant to hold one row for each deadline type that the clinic sees regularly. Each row gives a typical range counted from the triggering event, such as service of a complaint. In the file's words, that range "is a plausibility window, not a holding." The Notes column cites the governing rule so that the student has something to recompute the deadline against.